**I've been treating `plugin_id` from the plugin usage endpoint as our plugin's ID, but the values look like names with an @ in them. What's going on?**

Despite its name, `plugin_id` doesn't currently hold the plugin's ID. In the Claude API's Get Plugin Usage response (`/v1/organizations/analytics/plugins`), it repeats the value of `qualified_plugin_name`, the plugin and marketplace name such as `serena@claude-plugins-official`. For now, the ID of your organization's own matching plugin sits in `organization_plugin_id`.

A future API version will change this: `plugin_id` will return the plugin's ID, taking over the ID that `organization_plugin_id` carries today. If you want the plugin-and-marketplace string, read `qualified_plugin_name` directly.